An engineering manager at an education startup has a fixed seasonal launch date and is asked whether an AI study feature can be ready in time. She wants an example of how quickly one company did it, and how the rest followed.

Notability shipped the first version of Notability Learn, its Claude-based study layer, in two months, in time to anchor its back-to-school release in 2024. Chief Product Officer Marc Provost said the integration went smoothly in part because "we used Claude itself to improve our prompts and fix issues."

Not everything arrived at launch. Live Smart Notes (real-time summaries built from audio recordings), new quiz types, summaries and takeaways came in later updates timed to new Claude releases, alongside steady gains in the quality of the study materials.